Priya runs communications for a small furniture maker. Three freelancers write her product pages, and the copy no longer sounds like one company. She wants a list of what is off, ranked by how much it matters, with rewrites she can paste in.

The `brand-review` skill is built for this. It is part of the Marketing plugin in Anthropic's GitHub repository anthropics/knowledge-work-plugins, a plugin designed primarily for Cowork, Anthropic's agentic desktop application, that also works in Claude Code. The skill reviews marketing content against a brand voice, a style guide and messaging pillars (the key themes a brand repeats). It flags deviations by severity and gives specific before/after fixes. Priya can install the plugin like this:

```bash
claude plugin marketplace add anthropics/knowledge-work-plugins
claude plugin install marketing@knowledge-work-plugins
```